When bringing chats and projects from the Claude for Government web app into Claude Desktop doesn't work, the first response is to run it once more. Repeated failures are a matter for your administrator, and so is any content that seems to be absent after the process ends. Copying is all that the Claude for Government Web import does.